# Worked Example: A Cart and Checkout Redesign with StoreConnect Agent Skills

Suppose a developer is reworking the cart and checkout pages as part of a major redesign of a StoreConnect storefront. One possible path through the StoreConnect Agent Skills plugin, which is listed in the Claude marketplace, runs as follows.

**Planning.** A major redesign is the stated use for the `sc-store-designer` agent. It plans the redesign, coordinates content, data, theme and quality work, and sets out a safe sequence for implementation.

**Building.** The frontend work suits `sc-theme-developer`, the agent that implements StoreConnect Liquid templates, theme assets, forms, components, controllers and styling. Two skills bear on these pages:

- The cart and checkout depend on forms, which `storeconnect-forms` covers. It deals with the Liquid form tag and with the registered names and usable fields of storefront forms. Add-to-cart, cart, the four checkout steps, vouchers and promo codes are among them, as are login, register and account.
- If the cart summary is built as a reloadable component, the relevant skill is `storeconnect-components`. Its topics include the `{% component %}` tag and its reload events, `{% context %}` state that survives a reload, and lazy and deferred rendering.

**Publishing.** Once a change is staged, the developer runs the publish command:

```
/sc-publish
```

It handles one staged change in a fixed order. The change is reviewed, a human gives explicit approval, the change is submitted, and it is then verified live. For deployment planning and cache rules, the command's description says to load the `storeconnect-sync-deploy` skill.